Kenji's warehouse assistant uses a weaker model that sometimes picks the wrong tool from his Model Context Protocol (MCP) server. He considers two fixes to propose: a mandatory new structure that every implementation must carry, or some optional hints that a model may use.

The MCP design principle "capability over compensation" separates the two. Models improve faster than protocols evolve, so MCP avoids adding permanent structure to work around limitations that are likely temporary. The limitation fades, but the complexity remains. The mandatory structure is at risk on exactly this ground. The principle is not a license to ignore today's reality, though: optional context that weaker models lean on and stronger ones ignore costs nothing. Kenji's optional hints fit that description, which makes them the version that aligns with the principle.